The `-listen` flag of `cma-server-admin login` matches a developer's terminal login to the redirect URI registered for a self-hosted Claude Managed Agents server. For an identity provider that requires the port in the redirect URI, the administrator registers a URI with a fixed port, such as `http://127.0.0.1:8123/callback`. Developers add the corresponding flag to the login command, which for that URI is `-listen 127.0.0.1:8123`.